**The `result` field on `ResultMessage`**

`result` contains the final text output of a Claude Agent SDK run and is present only when the `ResultMessage` subtype is `success`. Check both `subtype` and `is_error` before reading it. If the loop ends on a failed API request, such as a failed sign-in or a rate limit, the subtype is still `success`, `is_error` is `true`, and `result` holds the error text, which can be empty.

```python
from claude_agent_sdk import ResultMessage

def final_text(message: ResultMessage):
    if message.subtype == "success" and not message.is_error:
        return message.result
    return None
```